**How the credential method set extends the vault method set**

A vault in Claude Managed Agents (beta) has six SDK methods, and the credentials nested beneath it have those same six plus one. In Python and TypeScript the shared names are `create`, `retrieve`, `update`, `list`, `delete` and `archive`, and the extra is `mcp_oauth_validate`. Go uses `New`, `Get`, `Update`, `List`, `Delete`, `Archive` and `McpOauthValidate`. The resource holding these seven is `client.beta.vaults.credentials`, or `client.Beta.Vaults.Credentials` in Go.